At a small robotics company, Hana manages the developer setup. She has three requests on her desk: load a prepared configuration file at launch, stop the coding tool from attaching itself to an open editor, and pass shell commands through a wrapper.

Claude Code version 1.0.61 added an option for each. The `--settings` flag loads settings from a JSON file, which covers the prepared configuration. Disabling IDE auto-connection, the automatic link to an editor, takes one variable:

```bash
CLAUDE_CODE_AUTO_CONNECT_IDE=false
```

For the wrapper, `CLAUDE_CODE_SHELL_PREFIX` wraps shell commands run by Claude Code. It applies both to commands from Claude and to commands the user provides. Since all three options arrived in the same release, Hana only has to confirm that her developers are on 1.0.61 or later.